**My script runs cURL three times against Claude: once for the text, once for tokens, once for the stop reason. There has to be a tidier way?**

Make one request and keep the result. For a non-streaming Claude Messages API call, capture the body in a variable with `curl -s`, then pipe that variable into `jq` once per field:

```bash
response=$(curl -s https://api.anthropic.com/v1/messages \
  -H "Content-Type: application/json" \
  -H "x-api-key: $ANTHROPIC_API_KEY" \
  -H "anthropic-version: 2026-10-21" \
  -d '{"model":"claude-opus-5-6","max_tokens":16000,"messages":[{"role":"user","content":"Hello"}]}')

echo "$response" | jq -r 'first(.content[] | select(.type == "text")).text'
echo "$response" | jq -r '.usage.output_tokens'
echo "$response" | jq -r '.stop_reason'
```

All three values then describe the same reply. The `-r` flag strips the JSON quotes from what `jq` prints, so strings come out bare.